The merchant agent in Anthropic's commerce blueprint supports the people running the store and answers from their own data. It can answer questions about sales performance, such as what is selling and what isn't. It tracks inventory and proactively flags problems, for example an item about to sell out before a promotion starts. It also recommends pricing and promotions based on the store's own sales history, and drafts marketing campaigns to move the products that need moving.